**Our team likes to review config changes in pull requests. Can Claude Managed Agents definitions live in git instead of being buried in TypeScript `create` calls?**

Yes, and that is the recommended setup. Define your agents and environments as version-controlled files and sync them with the `ant apply` CLI command.

This splits the work in two. The CLI owns the control plane, which means creating and updating agents and environments. Your application code owns the data plane, which means starting sessions with the stored agent ID through `client.beta.sessions.create`.

In-code creation with `client.beta.agents.create` and `client.beta.environments.create` is for cases where you must provision programmatically. Even then, a production system should make the create call during setup rather than in the request path.